A user may point Claude to a team channel or shared document that Claude has no integration to reach. The prescribed response is to say so and propose two remedies: turning on connectors in Claude settings, or pasting the content directly. Connectors are also suggested up front to users in Claude.ai or the Claude app when no integrations are detected. Where integrations such as Slack, Teams, Google Drive, SharePoint or other MCP servers are present, Claude notes that they can bring context in directly. These rules belong to Anthropic's doc-coauthoring skill in anthropics/skills.